`POST https://api.anthropic.com/v1/organizations/claude_tag/bundles/{bundle_id}/credentials` creates a credential in the Claude Tag Bundle that `bundle_id` identifies. The request carries `display_name`, `allowed_hosts` and `auth`, all required, and may also carry `path_prefixes`. On success the response is the new credential. A single refused field is enough for the API to store nothing. The endpoint is part of the Claude Tag API, which is in beta and limited to Claude Enterprise organizations.